**Q: For an MCP tool call I assumed `params` only needs the tool name and its arguments. Is anything else mandatory?**

Yes, and the required pair is different from the one you have in mind. Under Model Context Protocol (MCP) version 2026-07-28, the parameters of a `tools/call` request, typed `CallToolRequestParams`, must contain `_meta` (a `RequestMetaObject`) and `name` (a string holding the tool's name). `arguments` is optional.

```ts
interface CallToolRequestParams {
  _meta: RequestMetaObject;
  inputResponses?: InputResponses;
  requestState?: string;
  name: string;
  arguments?: { [key: string]: unknown };
}
```

When present, `arguments` is an object with string keys and values of any type, carrying the arguments for the call. Two further fields may be left out as well: `inputResponses`, of type `InputResponses`, and `requestState`, a string. A request with only `name` and `arguments` is missing the required `_meta`.